**Tracing a consultation through a response's blocks**

Reading a Claude Messages API response, you might find some text, then a `server_tool_use` block named `advisor`, then an `advisor_tool_result` block, then more text. The first block marks the moment the working model (the executor) asked for help. Between the two blocks, Anthropic ran a higher-intelligence model on its servers as its own inference pass, feeding it the executor's transcript. The second block delivered the guidance, and the later text was written with it in hand. This pattern is one call of the beta advisor tool.